Each federation rule (`fdrl_...`) in Workload Identity Federation for the Claude API connects a federation issuer, which is a registered identity provider, to a service account. The rule defines its match conditions, which an incoming JWT must satisfy, and its target, the service account that a matched JWT maps to. It also defines the authorization that applies on a match: the OAuth scope granted on the minted token and the lifetime of that token.